Six weeks after rolling out Claude in Excel, PowerPoint, Word, and Outlook, an IT adoption lead at a consulting firm faces three questions from the steering committee. Which people are using it? Where is it being used? How much is the firm using it overall?

All three map onto what the Claude Enterprise Analytics API returns for Claude for M365, the collective name for those Office add-ins. The API exposes aggregates at three levels: per user, per surface, and per organization. He can pull them into the reporting pipeline that already produces the committee's slides, checking the Claude Enterprise Analytics API reference guide for endpoints, request shapes, and aggregation windows.

This works because the firm's consultants sign in with their Claude accounts directly. Deployments routed through Amazon Bedrock, Google Cloud Vertex AI, Microsoft Foundry, or an LLM gateway track usage through cloud billing consoles and gateway logs instead.